On match nights, a football app's recaps from the Claude API are mostly quick, but the slowest few take far longer than on a quiet weekday. The prompts are no longer than usual. The logs show those requests first received a 429, the rate-limit error, and succeeded only on a retry.

Retries after 429 errors can themselves become the slow tail of latency. A shorter prompt or a faster reply shortens the typical recap, but such levers don't bound the slowest ones (p99).

The remedy is rate-limit headroom: the application should keep its traffic, including the match-night peak, below its rate limits with room to spare. The developer should also check the Claude SDK client's timeout and retry settings against the app's latency target, and confirm in the errors documentation which failures get retried.